# Python sketch: verdicts when a Security posture attestation is present

In the daily Claude Compliance API comparison, each security control left after the set-aside rules is represented by its newest stored Activity Feed attestation activity by `created_at`, or by none. It fits exactly one of 17 decision-table rows, yielding Match, Expected, or Look into. This function covers response entries that show an attestation. The caller parses timestamps into `datetime` values, because they are compared as times, and handles `failed` with a `null` `current_value` separately.

```python
PAIRS = {
    "completed": {"attested_completed"},
    "accepted_risk": {"attested_accepted_risk", "failed_check_accepted_risk"},
    "control_failed": set(),
}
SET = {"attested", "changed", "renewed"}

def verdict(action, value, created_at, attested_at, state, status, near_twin):
    state = state or "in_force"
    if action is None or created_at < attested_at:
        return "Look into: placeholder rules"
    if action == "lapsed":
        return None  # decided by the lapsed rows
    if action in SET and created_at == attested_at:
        if state in {"review_due", "check_passing", "setting_changed"}:
            return "Expected"
        if state == "in_force":
            if status in PAIRS.get(value, set()):
                return "Match"
            return "Look into: support"
    if created_at > attested_at:
        return "Expected" if near_twin else "Look into: support"
    return "Look into: review once"
```

A `null` `state` is treated as `in_force`. The placeholder rules govern stand-in records for what one source lacks.

The three other states mean the attestation is not in effect despite equal times. Act once on each new state without waiting for an activity; a return to `in_force` resets that.

`near_twin` is true when another activity has almost the same time, since such changes can be stored in either order.

The support outcomes mean contacting Anthropic support once, after the next run that reads the organization repeats the result. The last line is the catch-all row for any other combination.